Suppose Claude Desktop on Windows reports a `ProxyJump`, Kerberos or host key check problem, and PowerShell's `ssh -V` output is something other than `OpenSSH_for_Windows_` 9.4 or later. You have two routes: install Microsoft's newer OpenSSH build, or add the Windows optional feature named **OpenSSH Client** and apply pending Windows updates. Finish by quitting and reopening Desktop. Should the message appear again on a computer that another person manages, Desktop's logs are what to send them.